# How long batched Claude requests take

Under 1 hour is the usual wait for a batch of Claude Messages requests, though it describes most batches and not all of them. The outer boundary is 24 hours: a batch still unfinished at that point expires. Access to results opens at the earlier of two moments, the completion of every message or the 24-hour mark. These timings govern each Message Batch in the Message Batches API.